Every time Amara tweaks the instructions for her documentation-checking helper, she quits Claude Code and relaunches it. She is a technical writer and does this a dozen times a day.

Most of those restarts are unnecessary. Her helper is a subagent, a Markdown file defining a specialized assistant, and Claude Code watches both `~/.claude/agents/` and `.claude/agents/`. When she adds or edits a subagent file on disk, or asks Claude to write one, Claude Code detects the change within a few seconds. The next delegation uses the updated definition.

Some cases still need a restart:

- Claude Code doesn't watch `.claude/agents/` inside directories added with `--add-dir` or `/add-dir`. After adding or editing a subagent there, she must restart to load the change.
- Sessions started with `--disable-slash-commands` don't watch these directories at all.